**A long manual in every Claude API request**

Suppose each request carries a lengthy policy manual although a typical question touches one section. Those tokens can be saved by placing the manual behind a tool or a skill. Two checks decide whether to do it. If calls routinely draw on most of the text, keep it in the prompt. If eval results show failures on cases that depend on rules the model must now seek out, the lever does not fit either.